**One set of site rules for both browser features**

An admin who wants to limit the websites Claude can reach from Claude Desktop on third-party (3P) can either block specific sites and leave the rest open, or permit only specific sites. For an organization managed from the Enterprise Admin Console, the Claude in Chrome extension and the built-in browser share these permissions. The choice is made on claude.ai under **Organization settings**, on the **Claude in Chrome** page, where sites are entered with the button labeled **Add websites**.